Basel SMA capital, RCSA scoring and KRI breach detection are three operational-risk tasks that a single Claude marketplace skill has functions for. Its listing also names scenario analysis, BEICF, OpVaR and the loss distribution approach, which it abbreviates as LDA/AMA. These belong to pyvar's 44 operational-risk functions, executed on the live pyvar.com API. The skill that covers them is `pyvar-operational-risk`, shipped in the plugin Pyvar Operational Risk.